**Questions and answers: intake and standards in science differentiation**

These answers describe what the science reference of the `k12-lesson-differentiation` skill, in the anthropics/k12-teacher-skills repository, instructs Claude to do before it builds tiered materials.

*Must a teacher paste a lesson again if it already came up in the chat?*
No. Under Scenario A, a lesson produced or discussed earlier in the conversation is used directly, with no request to share it again.

*What happens when there is no lesson to work from?*
Scenario C has Claude ask before going further. The teacher is invited to paste a lesson, share a file, or supply the grade, topic and standard.

*Once a linked lesson has been fetched, can standards grounding be skipped?*
It cannot. Fetching completes only Step 1 and does not replace Step 2, "Ground in standards". Omitting Step 2 at that point counts as the same critical failure as omitting it for an uploaded lesson.

*Where do the standards come from?*
If the Learning Commons Knowledge Graph is connected, Claude follows the Science section of `references/learning-commons-kg.md`, and when the state is known from Step 0 it passes the relevant jurisdiction in the call. If it is not connected, Claude proceeds from best knowledge and puts the disclaimer footer on the teacher plan.

*How is OpenSciEd (OSE) recognized?*
Either the teacher names it ("OpenSciEd," "OSE," "we use OpenSciEd"), or the uploaded lesson shows Driving Question Board (DQB) references, Scientists Circle or consensus model activities, or an objective framed as "What are we figuring out?"

*What if the teacher says "I use OpenSciEd" but the lesson carries curriculum branding?*
The teacher's explicit statement wins, and the lesson is treated as OSE-confirmed.